# Terms, role and access: what gates EFS features

Several Enterprise Frontier Safeguards (EFS) features on Claude Platform depend on conditions at the organization or user level. A platform that offers EFS to its customers can often explain a missing feature by checking these conditions.

**The EFS terms** matter in two places. Downloading the eligibility list requires that the organization has accepted the terms and is also approved to offer EFS; one without the other isn't enough. When the request for the newest list version returns a 404 error or an empty `data` list, check both, and confirm that the credential doesn't come from the platform's internal organization. A lasting error or an empty list goes to the Anthropic account team. The exception is a platform whose customers apply to Anthropic directly, where this 404 is expected. The second place is the **EFS eligible** control in the Claude Console.

**The Organization Admin role** is the other thing to check for **EFS eligible**. If the control stays hidden with the role and the accepted terms both in place, ask the account team. The role also matters for **Encryption keys**, together with having **Organization** selected on the **Data retention** page.

**Access to EFS** is what to check when **Configure** is absent from the **Programs** page. It also starts a clock: if **Encryption keys** is still missing a day after access arrived, ask the account team or contact Anthropic support.

**Eligibility list version** has a different fix. Without that control, the Console can't record that a customer matched the list, so a customer found on the list is marked as eligible with the API. If the control is present and only the version you matched against is absent, match the customer against the newest list first.